The Blender connector does not require any knowledge of Python. You describe the result you want in your Blender scene, and Claude writes the Python and runs it. If you want to review the code or learn from it, you can ask Claude to show it first. The connector is used from Claude Desktop, with Blender open on the same machine.